# How to host the Claude Desktop offline package in your own apt repository

The offline `.deb` of Claude Desktop on third-party (3P) for Ubuntu 22.04 or later doesn't add Anthropic's apt repository to a device. Delivering each new version is therefore the administrator's job. You can repeat the offline install steps for every release, or you can publish the package in an apt repository that you run. These steps cover the second route.

1. **Download and verify.** Fetch the new `.deb` on a connected computer and check its signature.
2. **Rename and publish.** Run `dpkg-name`, which comes with the `dpkg-dev` package, on the file, and add the renamed file to your repository.
3. **Sign.** Sign the repository with a key of your own, and point to that key with `signed-by` in the apt source on every device. Leave `trusted=yes` out, since it makes `apt` accept the repository without a valid signature.

## Rules for the repository

**Give the offline package a repository to itself.** When a device that runs the standard package can reach the repository, `apt` swaps the standard package for an offline version that is the same or newer.

**Review your apt pins.** A pin is an apt rule about which versions of a package to prefer. The offline package writes one that blocks standard versions of Claude Desktop. Any pin that you define on `claude-desktop` can override it.

**Preserve the version suffix.** Offline versions end in `+offline`. If you repackage the file, that suffix has to remain in the version.